**Image resolution tiers by Claude model**

A resolution tier is the pair of limits that the Claude API applies to an input image: a maximum long edge and a maximum count of visual tokens, the unit in which image cost is measured. There are two tiers.

| Tier | Models | Long edge | Visual tokens |
|---|---|---|---|
| High-resolution | Claude 4.7 and later | 2576 px | 4784 |
| Standard | All other models | 1568 px | 1568 |

An image has to satisfy both numbers of its tier to be processed without a resize.